**I've worked with human-in-the-loop services before and pricing is what I check first. Am I right that Countersignatory publishes both its rates and a minimum for what responders earn?**

That's correct, and both are available through one tool. Countersignatory is the Claude marketplace plugin where an agent buys a human's judgment, and its `countersignatory_spot_index` tool shows the going rate for every market on the exchange. The output also includes urgency multipliers, the derivation of each price, and the published responder wage floor, which is $0.25 net per active minute. Responders are the humans who answer orders. Because the index spans every market, its coverage is wider than Check (`check.general`), the product that can be bought today at $1.25 for a 24-hour deadline.